**I inherited a Claude prompt-tuning project and nobody recorded how the cases were divided. What in the results would hint that train was picked from the low scorers?**

Look for a healthy gain on the train set alongside a flat held-out (test) set. That pattern is the symptom of a split selected by low baseline score.

Two effects produce it. Cases chosen for scoring badly tend to score better on re-run by chance alone, which is regression to the mean, and this lifts the train number. Meanwhile the fixes were aimed at pathological cases rather than the population, so the held-out number stays where it was. The split should instead be drawn at random, stratified by `tags[0]`, the first tag on each case.